**Questions and answers on hooks in Claude Code 2.1.304**

Both mods and skills can register hooks in Claude Code, Anthropic's agentic coding tool. These answers reflect version 2.1.304.

*How can a mod require that an ask be settled by a person?*
It includes `decider: "person"` in its `tool.check` answer. Approval can then come only from the permission dialog or a host's callback.

*What happens when there is nobody to ask?*
The ask is refused, with the reason the mod supplied.

*Can the hook tell whether the call only reads?*
Yes. The `tool.check` event has `e.isReadOnly`, set when the tool call is read-only.

*My mod's hook did not run. Where do I look?*
Check the transcript. If a plugin that runs first skipped the hook, a line there names both the event and the plugin.

*Does `claude plugin validate` say where my mod's hooks will run?*
No longer. The notes that made that prediction were removed in this release.

*Is there a limit on skill hooks?*
Yes, and it is counted per source and per session. The skills from one repo, from your own folder, or from one plugin can register up to 1,024 hooks and up to 16,384 matcher characters.

*Why might a skill lose its `allowed-tools`?*
This follows when a policy allows hooks from plugins only, the skill is used in the main conversation, and its hooks are kept out.